The billing alert in a language-tutoring app never fires. Its Java back end catches `RateLimitException` from the Anthropic SDK, and the alert relies on a separate handler for the monthly spend cap, which the Claude Messages API marks with an error code on its 429.

In the Anthropic Java, PHP and Ruby SDKs, an error class also catches its subclasses. `RateLimitException` in Java and PHP also catches `EnforcedSpendLimitReachedException`, and Ruby's `RateLimitError` also catches `EnforcedSpendLimitReachedError`. The narrower class therefore has to come first, ahead of the rate-limit handler.

Every error code has a class of its own. For the spend cap, these are:

- Java: `com.anthropic.models.EnforcedSpendLimitReachedException`
- PHP: `Anthropic\EnforcedSpendLimitReachedException`
- Ruby: `Anthropic::EnforcedSpendLimitReachedError`

The tutoring app catches the Java spend-cap class first and sends its alert there, leaving other 429 responses to `RateLimitException`.